During a busy sales weekend, Priyanka, a site reliability engineer at an online grocer, has five dashboards open. One shows request volume, another shows spending, and the rest show how quickly individual services respond. She wants those numbers side by side instead of spread across tabs.

The MuleSoft plugin in the Claude marketplace includes a feature named Monitor that covers these three measures. According to the MuleSoft listing, Monitor lets users of the MuleSoft MCP (Model Context Protocol) server "track traffic, cost, and performance across every service in a consolidated view." The word "consolidated" is what matters for Priyanka, because the three measures are brought together and the scope is every service. Monitor is one of four key features in the listing, along with Scan, Discover and Govern. The plugin is added through "Add to Claude".